**Q: How do I get page 2 of Claude's token usage report? Do I send `page=2`?**

A page number is not what the parameter takes. On the Claude API's beta endpoint `GET /v1/organizations/analytics/usage` (Get Token Usage By Dimension), the optional `page` query parameter takes an opaque cursor. Copy the value of the `next_page` field from the previous response and pass it as `page` on the next request. Leave `page` out of the first request.

```
GET /v1/organizations/analytics/usage?starting_at=2026-03-01T00:00:00Z&group_by[]=model&page=<next_page value>
```

Because the cursor is opaque, pass it back as received instead of building one yourself. Authenticate with an Admin API key or a key that has the `read:analytics` scope. The endpoint is unavailable to organizations with HIPAA readiness enabled.